Personal accounts on claimed domains are spared migration or deactivation at the deadline if the pending domain claim is cancelled before taking effect, and the Compliance API logs that as `domain_claim_cancelled`. While a claim is pending, Anthropic staff or an automated process can shift its migration deadline earlier or later, which produces `domain_claim_deadline_updated`. The beginning of a domain capture claim over personal accounts on verified domains appears in `GET /v1/compliance/activities` as `domain_claim_initiated`.